**Q: I looked for `message.request_id` on a Claude response in Python and only found `_request_id`. Is the underscored one an SDK internal I should stay away from?**

No, that is the one to use. In the Anthropic Python SDK, `_request_id` is a public property despite its prefix, and application code can read it and write it to logs. Python convention usually treats a leading underscore as "private", but that reading does not apply here.

```python
message = client.messages.create(...)
print(message._request_id)  # req_018EeWyXxfu5pfWkrYcMdjWG
```

The value comes from the `request-id` header of the HTTP response, and it looks like `req_018EeWyXxfu5pfWkrYcMdjWG`. Every response object exposes it. Its main use is in failure reports to Anthropic, where it should be included.